Suppose Claude declines ticket 37 in a 100-ticket test of a support router built on the Claude API. In Anthropic's Python evaluation example, that ticket is recorded as misclassified and the remaining tickets can still be scored. There is no summary or intent to report, so both come back as empty strings. Token statistics are handed back anyway, since some refusals are billed. The function detects the case through the response's `stop_reason` and expresses the whole outcome in one statement:

```python
if message.stop_reason == "refusal":
    return "", "", False, usage
```

Here `usage` holds the value of `message.usage`.